**Q: I added `curl` to my deny list in Claude Code. That blocks network access, correct?**

Not entirely. A rule in `permissions.deny` stops Claude from running the command, but it matches the command as written. For network enforcement that doesn't depend on the command text, you need sandbox network isolation, part of the sandboxed Bash tool configured with `/sandbox`.

For background, in Manual mode most tools that make network requests require your approval by default, and commands such as `curl` and `wget` prompt you. You can approve once, block them through `permissions.deny`, or add an allow rule if you want them to run:

```
Bash(curl *)
```